The database of a public-transit app records how many characters riders type into delay alerts, but Claude's prices are quoted per million tokens (MTok). An analyst needs a way to get from one unit to the other.

Anthropic's moderation cost estimate assumes 1 token per 3.5 characters for the input side. Its worked case is a platform with 1 billion posts per month at 100 characters each. That is 100B characters, which becomes 28.6B input tokens, or 28,600 MTok. The monthly input cost follows from each model's rate:

- Claude Haiku 5.5: 28,600 MTok × $0.10/MTok = $2,860 USD
- Claude Opus 5 or Claude Opus 4.8: 28,600 MTok × $5.00/MTok = $143,000 USD

The analyst divides the app's monthly character count by 3.5 and applies the same rates. Output tokens are a separate line, and actual costs might differ from these estimates.